Claude memory holds what Claude remembered from earlier chats, and it is not cleared when a chat is removed. Deleting a chat doesn't delete what Claude remembered from it. People can, however, delete individual memories. In a Team or Enterprise organization this applies once memory is on for the organization and the person has switched it on under Settings > Memory.